**Q: I keep hitting the left arrow in Claude Code and my session jumps to the background. I assume the fix goes in settings.json like everything else?**

The shortcut can be turned off, but not in that file. In Claude Code, the `←` shortcut backgrounds the session and opens agent view, and the `leftArrowOpensAgents` setting can turn it off.

This key belongs to a short group of global config keys that Claude Code keeps in `~/.claude.json` instead of in a settings.json file. Watch the similar paths: `~/.claude.json` is the global config, while `~/.claude/settings.json` is the user settings file. Set `leftArrowOpensAgents` in the first one.